**`status` and `is_error` are mutually exclusive**

`status` (with the values `running`, `completed` and `failed`) and `is_error` are both fields of a Claude API `tool_result` block, but one block can't carry the two together. The values make no difference: even a matching pair such as `status: "failed"` and `is_error: true` isn't allowed. Since those two settings mean the same thing, either one alone reports an error. This block uses only `status`:

```json
{
  "type": "tool_result",
  "tool_use_id": "toolu_01",
  "content": "The test runner crashed.",
  "status": "failed"
}
```